**Choosing an interval for the refresh scheduler**

Pick a gap shorter than 10 minutes between refresh calls for the same customer, for example 5. Anthropic's full refresh sample for Linked billing, part of the Claude Platform OAuth beta, acts when under 10 minutes remain on the customer's access token. A slower schedule can step over that stretch and miss it. In the Python version the threshold is written in seconds:

```python
REFRESH_MARGIN_SECONDS = 600
```